# Questions and answers: how Zapier connects Claude to other systems

These answers draw on Anthropic's Claude Enterprise case study on Zapier. MCP stands for Model Context Protocol.

**How much did MCP matter in Zapier's choice of Claude?**
It was an important reason. Reid Robinson, Zapier's Lead Product Manager of AI, called Claude's ability to work with MCP servers "incredibly powerful," noting that it links Zapier's internal tools and data sources.

**What is a simple example of MCP use at Zapier?**
Team members search Slack by keyword through the Zapier MCP in Claude.

**Is it used for more strategic work?**
Yes. Robinson uses Claude with Zapier's MCP integration to gather strategic intelligence. When he prepares for an industry event, he has Claude research the attendees with Zapier's CRM (customer relationship management system) and web search capabilities. The result is instant context about customers and prospects that he would not otherwise know.

**What MCP work was Zapier doing when the case study was written?**
Under its MCP platform strategy, Zapier was creating internal servers that help Claude navigate the company's codebase. It was building tools for particular teams in areas like developer experience and design, and it was exploring how Claude could power more sophisticated customer-facing agents through the Zapier platform.

**Do Zapier's customers use Claude as well?**
They do, through the Anthropic integration on Zapier. The case study reported that this integration was processing 10 times more tasks than the year before, as users built workflows that apply Claude's capabilities to their own businesses.